**Q: Our OpenAPI file and our real API keep getting out of sync. What in the Swagger Contract Testing plugin would catch that?**

Look at the drift-testing skill. Within Swagger Contract Testing, a Claude marketplace plugin for PactFlow and Pact contract testing, drift-testing verifies API implementations against OpenAPI specifications using the Drift CLI. The mismatch you describe, where implementation and specification no longer agree, is called spec drift, and catching it is the stated purpose of this skill. It also supports Bi-Directional Contract Testing, abbreviated BDCT. Its description says to use it when the user mentions Drift, among other topics.